**Where to look for changes between Zoom React Native wrapper versions**

To see what changed between two versions of the Zoom Meeting SDK React Native wrapper, a developer compares three files. API types are compared in `src/native/ZoomSDK.ts`. For Android, the option mapping is compared in `RNZoomSDKModule.java`, and for iOS the implementations of auth, join and start are compared in `RNZoomSDK.m`. Those comparisons, in that order, make up the first three of five steps in the upgrade checklist of the Zoom plugin's version drift guidance. That partner-built Claude plugin is in Anthropic's knowledge-work-plugins GitHub repository.